A developer migrating documentation into Confluence holds page bodies in different markup styles and must know which ones the server can translate, and into what, before he plans the job. Confluence converts between body formats (the representations of a page's content) with the v1 endpoint `POST /rest/api/contentbody/convert/async/{to}`. The confluence plugin's API reference in Anthropic's claude-tag-plugins repository lists the supported conversions:

- From `atlas_doc_format` to `editor`, `export_view`, `storage`, `styled_view` or `view`.
- From `storage` to `atlas_doc_format`, `editor`, `export_view`, `styled_view` or `view`.
- From `editor` to `storage`.

The starting format goes in the request body's `representation` field, and the target replaces `{to}` in the path. `atlas_doc_format` and `storage` convert to each other. `editor` has one listed target, `storage`. The formats `view`, `export_view` and `styled_view` appear only as targets, so he cannot plan on converting from them.